The director of a language school hears from new students that some of them searched on Google and others asked a chatbot for recommendations. She wants to know how visible the school is in both places, and how many people search for the courses it teaches.

Opus Growth, a plugin in the Claude marketplace, says in its listing that it shows where a user stands on Google and in AI answers. It names three measures: the user's Google rank, keyword search volume, and whether ChatGPT cites the user. For the director, the rank speaks to her position in Google results, the search volume to how often a keyword is searched, and the citation check to whether ChatGPT refers to the school. ChatGPT is the only AI assistant that the listing names for this feature.